Every month a few consultants hit their Claude limits by surprise and message Keiko, the finance operations lead, asking how much they've spent. She wants to know what they can already see for themselves.

Two booleans in the Claude Compliance API response of `GET /v1/compliance/organizations/{organization_id}/settings` answer this. `member_usage_dashboard_visible` ("Member analytics") reports whether members can see their own spend by product, model and skill. `member_usage_ring_enabled` ("Usage ring in the message box") reports whether members see a ring in the chat and Cowork message box when they're close to their own usage or spend limit. The ring shows how much of that limit they've used.

The ring setting doesn't apply to the mobile apps, so Keiko shouldn't draw conclusions from it about consultants who work mostly on their phones.